**Zoom RTMS compared across Meetings, Webinars and Video SDK**

RTMS, which streams media from Zoom to an app over WebSockets, is available for three products. The partner-built Zoom plugin for Claude sets out where they differ.

| Aspect | Meetings | Webinars | Video SDK |
|---|---|---|---|
| Webhook event | `meeting.rtms_started` | `webinar.rtms_started` | `session.rtms_started` |
| Payload ID field | `meeting_uuid` | `meeting_uuid` | `session_id` |
| App type | General App (OAuth) | General App (OAuth) | Video SDK App (SDK Key/Secret) |
| Participants | All participants | Panelists have full streams; attendees may not | All participants |
| Protocol after connect | Identical | Identical | Identical |

Webinars resemble Meetings in two respects. Both use a General App authorized through OAuth, and both identify the stream's event with `meeting_uuid`. The webinar payload does not use `webinar_uuid`, even though the event name begins with `webinar`.

Video SDK departs from that pattern. It needs a Video SDK App with an SDK Key and Secret, and its payload supplies `session_id` in place of `meeting_uuid`, next to `rtms_stream_id`, `server_urls` and `signature`.

On participant coverage the grouping changes. Meetings and Video SDK sessions both include all participants, and Webinars are the exception: full streams exist for panelists, while attendees may not have them.

Once the app has connected, these distinctions stop affecting the protocol, which is the same for all three products.